A customer emails a candle subscription shop to say she has moved, that her last box arrived broken, and that she would like the next one sent to her new flat. Rhys, who answers support for the shop on Subbly, wants to update her address, add a note about the breakage and credit her account.

The `subbly-customers-and-orders` component of the Subbly Ecommerce Toolkit plugin for Claude covers each step. It looks up and manages Subbly customers, orders and billing. With it, a user can find a customer and edit their details, tags, consent, notes, saved addresses, pickup contacts and payment methods. It can also give or remove store credit. For Rhys, that means finding the customer, changing her saved address, adding the note and giving store credit for the broken candle.